An administrator may want to see what access has been packaged for Claude's use in Slack. Connectors, repositories, and similar access are grouped under a name and made usable in a channel or workspace; such a group is a Claude Tag Bundle, and Claude Tag is Claude's teammate role in Slack. Listing Bundles and the Slack settings through the Claude Tag API requires an Enterprise Admin API key with `read:claude_tag`.